**Finding crash records for a whole computer**

Several volunteers share one Windows PC in a library's back office, and Word has closed unexpectedly more than once while they drafted newsletters with Claude for M365. The library's IT coordinator has been collecting handwritten notes about each incident and wants the records that Windows itself saved.

Windows Error Reporting (WER) keeps a report for each crash or hang. Machine-wide reports are stored under `%ProgramData%\Microsoft\Windows\WER`, and the folder to open for the whole machine is:

```text
C:\ProgramData\Microsoft\Windows\WER\ReportArchive
```

The times in the volunteers' notes remain useful, because the time of a problem is the key to every other record. A report lands in one of two folders, so if the machine-wide one has nothing relevant, the coordinator checks the signed-in user's folder, `%LOCALAPPDATA%\Microsoft\Windows\WER\ReportArchive`.